A podcast producer named Tomás records panel discussions over Zoom. He wants one track with everyone in it, and he also wants each guest's voice on its own for editing. His developer asks how to get both.

The Zoom Meeting SDK for Linux offers both through the raw audio delegate `IZoomSDKAudioRawDataDelegate`. The Zoom plugin's Linux guide shows two callbacks. `onMixedAudioRawDataReceived` delivers PCM audio mixed from all participants. `onOneWayAudioRawDataReceived` delivers audio from a specific participant and carries a `node_id` argument. The bytes are read with `data->GetBuffer()` and `data->GetBufferLen()`:

```cpp
class ZoomSDKAudioRawData : public IZoomSDKAudioRawDataDelegate {
public:
    void onMixedAudioRawDataReceived(AudioRawData* data) override {
        pcmFile.write((char*)data->GetBuffer(), data->GetBufferLen());
    }

    void onOneWayAudioRawDataReceived(AudioRawData* data, uint32_t node_id) override {
        // Process audio from specific participant
    }
};
```

The combined track comes from the first callback, and the per-guest audio comes from the second.